An IT support lead is drafting a short note for staff. Some colleagues work in the terminal with Claude Code, others use Claude Desktop, and he is about to write two separate lists of connection details for the company's Google Cloud setup.

The values themselves fit in one list. To connect to Claude on Google Cloud (Google managed), the service where Google operates the Claude models, Claude Code and Claude Desktop ask for the same two things:

- The Google Cloud project ID
- A region, such as `global`

This step comes after the project is ready and the person's own access is in place. In Claude Code, the login wizard asks for the project ID and the region. Afterward, `/status` shows them on the GCP project and Default region lines, so each person can check them against the note.